Discarding a file during cleanup can turn a narrow Terraform change into a full teardown. When the Terraform state for a customer-owned bucket on Google Cloud is left without its configuration, every resource still tracked in that state is planned for destruction, and the `prevent_destroy` protection stops working. The file in question is the setup file for customer-owned storage in the Enterprise Frontier Safeguards (EFS) beta, and it should stay with its state.